**Q: I keep seeing "feature-dev" mentioned alongside Anthropic's plugins. What is it?**

It is the Feature Development Plugin, which lives at `plugins/feature-dev` in Anthropic's `claude-plugins-official` repository on GitHub. That repository holds Anthropic's own plugins for Claude. The plugin provides a structured workflow for building new features, divided into 7 phases. Parts of the work go to specialized agents, which cover three jobs: codebase exploration, architecture design and quality review. The agents for those jobs are named `code-explorer`, `code-architect` and `code-reviewer`, and the workflow runs when you use the `/feature-dev` command.